**Finding Workspace Policy changes in the compliance feed**

When an organization changes its Workspace Policy, the Claude Compliance API logs the resulting rules on customer-managed keys, human review, safeguards data storage and transcript storage. They are reported in the members `external_key`, `human_review`, `safeguards_storage` and `transcripts_storage`, all reflecting the post-update state. Expect a member to be absent if the organization isn't enabled for it. The activity is typed `org_workspace_policy_updated` (object `OrgWorkspacePolicyUpdated`) and can be selected with the `activity_types[]` query parameter:

```
GET /v1/compliance/activities?activity_types[]=org_workspace_policy_updated
```